Open incidents that have gone silent are surfaced on two schedules in Anthropic's On-Call Kit, so that a human either closes or updates them. Those without an update for a shorter period appear in the morning sitrep, the daily situation report. Those quiet for a longer stretch appear in the weekly handoff. The team sets both periods, and the template's placeholders are 24h for the sitrep and 72h for the handoff. ONCALL.md, the kit's standing on-call policy template, calls this practice the "zombie sweep".